Contradictions and surprises in user research are meant to be recorded when themes are drawn out of the data. Alongside that, observations get grouped into themes, frequency is counted across participants, and impact severity is assessed. These instructions, under the name thematic analysis, are given to Claude by synthesize-research, a skill in the product-management plugin that Anthropic publishes in the GitHub repository anthropics/knowledge-work-plugins.